**Reusing a saved message in Claude Code**

Rather than retyping a request that goes out regularly, a Claude Code user can type / and choose it among the listed commands, provided a connected MCP server offers it. Claude Code then places the stored text in the conversation. If a small detail changes from one use to the next, a date for example, the message can leave a blank for that short value. A saved message of this kind is called an MCP prompt, and it is the person, not Claude, who decides to send it.